The iOS design guidance in the Zoom plugin's video-sdk skill sets a rule for three kinds of action in a Zoom Video SDK app: join, start and leave. Its wording is "Keep join/start/leave actions explicit and serial." Serial means that the actions run one after another and do not overlap. The Zoom plugin is a partner-built Claude plugin found in the GitHub repository anthropics/knowledge-work-plugins.